**Q: I assumed every user of the ip-legal plugin has to go through the enforcement questions during setup, since they seem central. True?**

That's mistaken. The cold-start-interview skill in the ip-legal plugin, part of Anthropic's claude-for-legal repository, tells Claude to skip Part 4 of the interview (enforcement posture) entirely when the user's mix of IP areas includes no enforcement work. Its example is a practice doing open source (OSS) compliance plus patent prosecution, with no trademark work and no assertion work. Mixed practices get a partial version. When one of several areas has enforcement, such as trademark, and the others don't, such as patent prosecution and OSS, the enforcement questions are asked only for the area that has it.